Priya leads a four-person platform team whose on-call rules live in people's heads. She wants one written document that both her engineers and Claude follow in the incident channel, and she wants her team to control what it says.

Anthropic's On-Call Kit (GitHub repository anthropics/oncall-kit, a reference implementation that is not maintained) provides this as `templates/ONCALL.md`, a template for a team's standing on-call policy. She copies it to the root of her repo. Its `{{...}}` placeholders are filled during oncall-setup Phase 2, the Interview. Suggestions mined from the team's incident history may appear as comments in the file, but a human sets every policy value. Later edits follow one rule, stated in the template's header: "This file is policy: changes go by PR." To adjust a threshold next quarter, Priya opens a pull request.